**Which flag makes Claude Opus 5.6 stream its reasoning live?**

*I want the reasoning text to scroll by while the model works. On Claude Opus 5.6 through the Claude API, it lands afterwards. What do I turn on?*

No such flag exists. On Claude Opus 5.6 and Claude Sonnet 5.6, each thinking summary arrives only after the reasoning ends, and no request setting changes that. Keep the stream open and the text will come.

Two beta features can fill the wait. Streaming an estimated token count lets you show progress while Claude thinks. Thinking titles, which you request in place of summaries by setting `display` to `"titles"` in `thinking`, show what Claude is working on. Titles reach streaming requests only, and some blocks won't have one.